**My research agent on Claude Managed Agents ran out of budget halfway through a report, which is painful because it had already done a lot of searching. Do I have to start a new session and pay for all that work again?**

You don't. The `budget_reached` stop is a pause, and the session keeps its files, tool state and conversation. Raise `max_list_cost`, the session's spending cap, above the list cost already consumed. That lifts the pause, and the session resumes the interrupted turn on its own from the state it stopped in, with its context intact.

With the Python SDK (`anthropic>=0.121.0`, beta `managed-agents-2026-04-01`) and `session` as the paused session:

```python
import anthropic

client = anthropic.Anthropic()

client.beta.sessions.update(
    session.id,
    budget={"type": "limit", "max_list_cost": {"currency": "USD", "amount": "500"}},
    betas=["managed-agents-2026-04-01"],
)
```

The amount is in cents, so this sets a $5.00 cap. A value at or below the consumed cost is rejected with a 400.